`FDA-Clinical-Protocol-Template.md`, the NIH/FDA template included with the clinical-trial-protocol skill in Anthropic's anthropics/healthcare repository, sets a test for what a study collects: "Data points collected in the study should support an objective or have a regulatory purpose." It concludes that careful consideration should be given prospectively, meaning ahead of time, to the amount of data needed to support the study's objectives.